**When `auto` is missing from the `Shift+Tab` cycle**

A developer presses `Shift+Tab` in the Claude Code CLI and never reaches `auto`. Launching with the flag below doesn't help either, because the session comes up in Manual mode:

```bash
claude --permission-mode auto
```

Both effects are what an administrator gets after blocking auto mode, the mode that lets a classifier model approve actions without routine prompts. The block comes from managed settings, where `permissions.disableAutoMode` has been given the value `"disable"`.